# Change request returned: client authentication settings that trust too much

**Context.** The team is configuring client authentication for its Linked billing app (beta, Claude API), the OAuth app through which customers pay for Claude usage from their own organizations. The back end runs on Google Cloud and proves its identity through Workload Identity Federation, with short-lived tokens from the team's own identity provider.

**Proposed:** a **Subject pattern** broad enough to cover every workload the company runs, client assertions that last two hours, and an `aud` value chosen by the team.

**Reviewer comments**

1. *Issuer: approved.* Google Cloud can sign the back end's tokens, as can AWS or Kubernetes. Any other OpenID Connect provider can be registered as a federation issuer. On the **Client authentication** tab, **Register a new issuer** and then **Register** adds one.

2. *Pattern: too wide.* `auth.claude.com`, Anthropic's authorization server, accepts any token from the identity provider that matches. The pattern is compared with the `sub` claim, so as written, unrelated jobs could speak for the app. Narrow it as far as the back end allows, or set claim conditions under **Advanced match options**.

3. *Lifetime: too long.* A client assertion is the JWT that shows a request comes from the app, and whoever intercepts it can use it until it expires. It must fit within the issuer's maximum lifetime, 1 hour by default, and should be kept short.

4. *Audience: not ours to pick.* Work through the tab in order: select the **Identity provider**, set which tokens match, and click **Save**. The tab then displays the **Expected audience**. The provider must put exactly that value in each assertion's `aud` claim.

**Status:** resubmit with items 2 to 4 fixed.